**Non-interactive sessions in Claude Code 2.1.246**

Non-interactive Claude Code sessions, meaning `-p` runs, SDK sessions and cloud sessions, gained automatic continuation in version 2.1.246. When a response is cut off mid-stream by a server error, a connection loss or a stall, the session continues that response on its own. Earlier versions ended with an error in these cases.